A game studio sends character dialogue requests to `api.anthropic.com`, and its programmers also use Claude Code with an API key. The tech lead wants one record of when someone at Anthropic looks at either kind of traffic.

Access Transparency, available to eligible customers, covers both. On the Claude API it covers prompts, completions and data directly embedded in the API inputs. Claude Code used with an API key is covered because its API traffic counts as Claude API traffic.

Coverage means that human access to this content generates `anthropic_access` events on the Compliance API Activity Feed, which she can select with the filter `activity_types[]=anthropic_access`. Coverage is narrowed to the APIs and features that zero data retention (ZDR) covers. For eligibility, she can check her contract terms or contact her Anthropic account representative.